**Ending, skipping and surviving errors at the "Query:" prompt**

Typing `quit`, `QUIT` or `Quit` at the "Query: " prompt of the Ruby MCP (Model Context Protocol) tutorial client leaves the session, as does reaching end of input, when `$stdin.gets` returns nil. Pressing Enter on an empty line simply prompts again. An exception raised while handling one question shows its message, and the session carries on. All of this behavior belongs to the `chat_loop` method.

```ruby
break if line.nil?
break if query.downcase == "quit"
next if query.empty?

begin
  response = process_query(query)
  puts "\n#{response}"
rescue => e
  puts "\nError: #{e.message}"
end
```